**Q: What's wrong with asking "Which expression matches the picture?"**

According to Anthropic's `k12-check-for-understanding` skill, the figure and that question together don't settle the answer, because factor order is a convention the picture cannot carry. The skill's rule is that the stem, meaning the question text, must say whatever a picture cannot. Its example of a working stem is "Which expression shows the number of groups times the size of each group?", which is settled by figure plus stem. A companion rule covers the figures themselves: they state in words what they show, so Claude writes "4 groups of 3 dots each" and not "dice". The markup for figures is in the skill's `references/output.md`.